**Worked example: one developer, two machines and a phone, on Claude Code 2.1.225**

A developer on a Team plan uses a macOS laptop, a Linux workstation and the Claude app on a phone.

She first wants her Claude Code web and mobile sessions to run on the workstation. Self-hosted environments, added in 2.1.224 for Team and Enterprise plans, cover web, mobile and desktop sessions on a user's own machines or containers, so she runs this there:

```bash
claude self-hosted-runner
```

Separately, she keeps a Remote Control session on the workstation, meaning a session that web and mobile clients can attach to. Her laptop session needs to contact it. Cross-session `SendMessage`, available since 2.1.224 on macOS and Linux, connects sessions on any of her machines, and `ListAgents` finds them. The workstation session is listed as `name [ref]`. Because she is on 2.1.225, the laptop can write first by name, without waiting to be messaged. Once she has confirmed that recipient, a same-named laptop session is never substituted for it when its own list couldn't be checked.

Later she attaches from the phone and sends a photo, which 2.1.225 passes straight to Claude with no separate tool call to read it from disk. When the session compacts its conversation, the phone displays the progress and the resulting boundary, and a `/clear` reset shows up there as well. If the connection fails, a persistent indicator offers details and a reconnect shortcut, where versions before 2.1.224 gave only an 8-second toast.

Back at the laptop, she starts `claude agents` in an untrusted directory and gets a workspace trust prompt, as she would with `claude`.